**Is there an `au` or `jp` inference profile for Claude Fable 5.1 on Bedrock?**

Neither one. Claude Fable 5.1 belongs to a group of five models that take only the `global` and `us` prefixes on Amazon Bedrock, with no `eu`, `jp` or `au`. The prefix is the first part of an inference profile ID and determines where AWS routes the request.

- Claude Fable 5.1: `anthropic.claude-fable-5-1`
- Claude Fable 5: `anthropic.claude-fable-5`
- Claude Mythos 5.1 (limited availability): `anthropic.claude-mythos-5-1`
- Claude Opus 5.6: `anthropic.claude-opus-5-6`
- Claude Sonnet 5.6: `anthropic.claude-sonnet-5-6`

Your choices for Fable 5.1 are therefore `global.anthropic.claude-fable-5-1` and `us.anthropic.claude-fable-5-1`. AWS adds prefixes over a model's life, so check its Anthropic model card for any that have appeared.